**I inherited a self-hosted Claude Managed Agents cluster. What are the release name, chart path and namespace of the sandbox chart, and where do I run Helm from?**

The release is `cma`, the chart is `kubernetes/chart`, and the namespace is also `cma`. Work from the top directory of the archive for your server's release:

```bash
helm upgrade cma kubernetes/chart --namespace cma -f cma-values.yaml --wait
```

A first install uses `install` in place of `upgrade`, with the rest unchanged. Here `cma-values.yaml` is the sandbox values file.

Check the timing if this upgrade moves an existing Amazon EKS install to `runc`, the standard container runtime. It removes the `gvisor` class, so hold off until you're finished with the sessions that use that class.